Three people had received a personal invite link from a graduate student in Germany. Her roommate already had a Claude.ai account, her brother signed up but never typed anything, and a lab partner signed up and asked Claude a question. She wanted to know how many chances to win she now held.

Under the Claude 4 Invite Sweepstakes, which Anthropic ran from May 22 to June 4, 2025, only the lab partner counted. An entry was earned for each unique person who did two things: signed up for a first-time Claude.ai account using the participant's unique referral link, and sent at least one message to Claude. The roommate's account was not a first-time one, and the brother would count only after sending a message within the entry period. Each user could collect no more than 100 entries.